File downloads give untrusted text another route into Claude's context when it browses through the Claude API's browser use tool (`browser_toolset_20260801`). When your application reports a download, the API turns the entry into text for Claude, quoting and escaping the values just as it does for tab titles. The values still have to be handled as untrusted. The ones concerned are the `url`, `path`, and `error` of a download entry in the `browser_state` block's `state_changes`.